**Agemo from applied AI lab to CodeWords: a timeline**

Anthropic's case study of CodeWords, a chat-based workflow automation platform for non-technical users, traces the path of its maker, the small European software company Agemo.

**1. The lab stage.** Agemo began as an applied AI lab. Its goal was an AI system able to generate back-end systems for workflow automation. To develop AI reasoning capabilities, the company worked with François Chollet, the inventor of Keras, and Mike Knoop, a co-founder of Zapier.

**2. The shift to a product.** The company's focus then moved to CodeWords, which carried that technical foundation into a product meant for anyone to use. Large language models (LLMs) shaped the design from the start. Co-founder Osman Ramadan explained: "We built the environment for LLMs from the beginning, considering them as stakeholders in our infrastructure. This enables us to focus on increasing intelligence rather than model-specific plumbing."

**3. At the time of the case study.** Ramadan said that Agemo was using the Claude Agent SDK as its starting point. He added that the company was in active discussions with Anthropic's API team about how to contribute its work back for the benefit of the broader developer community.

**4. The stated aim.** Co-founder Aymeric Zhuo said, "We want to be known for making automation accessible to everyone." He wants everyone to be able to build an automation, whether from WhatsApp, for personal productivity, for time management or for work. His point of comparison was Lovable, which he said made website creation accessible, and he wants Agemo to do the same for automation.